**Reusing hosted Managed Agents examples against your own server**

Examples written for the hosted Claude Managed Agents service can be pointed at a self-hosted server, because the two share one API. How you point them depends on the kind of example. A cURL example spells out `https://api.anthropic.com` in its URL, and that text has to become `$ANTHROPIC_BASE_URL` before the request is sent. An SDK or `ant` CLI example takes its destination from the environment instead. It reaches the self-hosted server as long as it runs in the terminal that has the server address in `ANTHROPIC_BASE_URL` and the server API key in `ANTHROPIC_API_KEY`.